When a firewall, a network restriction or a VPN gets between a request and Anthropic's Claude API endpoint, the possible symptom is an API connection error. Someone who sees that error should suspect their own setup first, since the problem is usually on the caller's side. "Usually" leaves room for exceptions, and Anthropic's Support team can be contacted if further assistance is needed.